The MCP connector and MCP tunnels both link Claude to MCP servers, and each removes a different piece of work. With the MCP connector on Claude Platform, Claude calls the tools of remote MCP servers and you do not run an MCP client of your own. With MCP tunnels, Claude reaches MCP servers inside your private network through an outbound-only connection, and no inbound ports are open.